**One assistant for a small shop's scattered tasks**

Priyanka runs a two-person ceramics shop, and her week holds seven unrelated jobs. She has to answer a wholesaler's email, understand how a glaze technique works, get through a long shipping contract, fix a small script on her website, think through a holiday sale, reply to a customer in French, and make sense of a sales chart. She assumed each job needed its own tool.

Claude, Anthropic's AI assistant, covers all seven. Claude can be used for writing, learning new things, summarizing text, coding, debating or brainstorming, translating languages, and analyzing images. Priyanka can ask Claude to draft the email, teach her the technique, condense the contract, work on the script with her, suggest sale ideas, translate her reply, and interpret the chart. Translation success varies by language, and French is one that Claude handles especially well.